A gcloud access token authenticates the request when Claude is used through Google Cloud (Anthropic managed) and a workspace needs adding to a telemetry destination's workspace list:

```bash
curl https://claude.googleapis.com/v1/projects/$ANTHROPIC_GOOGLE_CLOUD_PROJECT/locations/global/claudeOrganization/invoke/v1/organizations/telemetry_destinations/$DESTINATION_ID/workspaces/$WORKSPACE_ID \
    -X POST \
    -H 'Content-Length: 0' \
    -H 'anthropic-version: 2026-10-21' \
    -H "Authorization: Bearer $(gcloud auth application-default print-access-token)"
```

`$ANTHROPIC_GOOGLE_CLOUD_PROJECT` names the project, while `$DESTINATION_ID` and `$WORKSPACE_ID` name the destination and the workspace. The segment after `claudeOrganization/invoke` is the path of the beta endpoint Add a Telemetry Destination Workspace.